**Decision guide: picking a context edit and its beta in the Go SDK**

Context editing and compaction are both in beta on the Claude API. In the Anthropic Go SDK they share one entry point: `client.Beta.Messages.New`, with `ContextManagement` set on `anthropic.BetaMessageNewParams`. The field's type is `anthropic.BetaContextManagementConfigParam`, and its `Edits` member is a `[]anthropic.BetaContextManagementConfigEditUnionParam`. Two choices follow: which edit goes into that slice, and which string goes into `Betas`.

| Goal | Edit type | Beta |
|---|---|---|
| Compaction | `BetaCompact20260112EditParam` | `compact-2026-01-12` |
| Clearing old tool results | `BetaClearToolUses20250919EditParam` | `context-management-2025-06-27` |
| Clearing thinking | `BetaClearThinking20251015EditParam` | `context-management-2025-06-27` |

**If you want compaction,** pair these two pieces:

```go
Betas: []anthropic.AnthropicBeta{"compact-2026-01-12"},
```

```go
{OfCompact20260112: &anthropic.BetaCompact20260112EditParam{}},
```

**If you want a clearing edit,** the compaction beta is the wrong one. Both clearing types need `context-management-2025-06-27`, which the SDK also exposes as `anthropic.AnthropicBetaContextManagement2025_06_27`. A tool-result edit looks like this, with sample numbers:

```go
{OfClearToolUses20250919: &anthropic.BetaClearToolUses20250919EditParam{
    Trigger:      anthropic.BetaClearToolUses20250919EditTriggerUnionParam{OfInputTokens: &anthropic.BetaInputTokensTriggerParam{Value: 30000}},
    Keep:         anthropic.BetaToolUsesKeepParam{Value: 3},
    ClearAtLeast: anthropic.BetaInputTokensClearAtLeastParam{Value: 5000},
}},
```

The compaction edit can be an empty struct, while this one shows three settings: an input-token trigger of 30000, 3 tool uses to keep, and at least 5000 input tokens to clear.